Each time a new model release ships, a developer faces the question of which model to use. One way to answer it with confidence is to test the candidates against the developer's own use case and compare them on that basis. Hands-on techniques for doing this testing and comparison are what Anthropic's Code with Claude session on picking the right model sets out to cover.